**I put my tool's usage notes in `@JsonTypeName`. Wrong place?**

*In the Anthropic Java SDK I annotated a tool class with `@JsonTypeName("Get the weather in a given location")`, thinking it was the label that explains the tool.*

Yes, that text belongs in `@JsonClassDescription`, which describes when and how the tool should be used. `@JsonTypeName` overrides the tool's name, and the SDK uses its value as written. Both go on the class:

```java
@JsonClassDescription("Get the weather in a given location")
@JsonTypeName("lookup_weather")
static class GetWeather {
    public String location;
}
```

Without `@JsonTypeName`, the name is the class's simple name in snake case, so `GetWeather` becomes `get_weather`. Register the class with `addTool(GetWeather.class)` on the builder of the beta `MessageCreateParams` class.